Zero results in a per-member plugin lookup can mean two things in a Claude Enterprise organization: the person has no plugins, or the ID was wrong. The Plugins API answers a member ID or marketplace ID that matches nothing in the organization with an empty page rather than an error, so check the ID before drawing a conclusion. The lookup itself, which also covers former members, is `GET /v1/organizations/plugins` with the person's `user_`-prefixed ID in `owner_user_id`. The same caution applies to `marketplace_id`.